Flexible Grouping, in the ELA teacher plan of the `k12-lesson-differentiation` skill, has three contents. It lists the current tier assignments. It gives the evidence or basis for placement, for example "Placed based on prior writing sample / ORF score / exit ticket on [standard]" (ORF is oral reading fluency) or "Default profile applied — no diagnostic data available". And it states explicitly that groups are revisable after the formative check.